**Timeline: A New User from First Visit to Day 90**

The metrics-review skill, in the product-management plugin of Anthropic's knowledge-work-plugins repository, attaches measures to each point in a new user's early life with a product.

**Arrival and signup.** Acquisition metrics show whether new users are finding the product. The skill tracks the volume and trend of new signups or trial starts, the rate at which visitors become signups, the channel mix (where new users come from) and, for paid channels, cost per acquisition.

**First session or first few days.** The activation event, the moment when a user first experiences the product's core value, should be achievable in this window. Creating a first project, inviting a teammate, completing a first workflow and connecting an integration are the skill's examples. A team finds its own event by looking at what retained users did that churned users did not, and the event should strongly predict long-term retention. Activation rate is the percentage of new users who complete that key action. Time to activate (from signup to activation), setup completion rate (the percentage who finish onboarding steps) and first value moment are measured here too.

From this point the measure is retention: of users who started in period X, the percentage still active in period Y. Each checkpoint carries a question.

**D1, the next day.** Was the first experience good enough for the user to come back?

**D7, one week.** Did the user establish a habit?

**D30, one month.** Is the user retained long-term?

**D90, three months.** Is this a durable user?